To split its Claude costs among departments, a university's library-research helper records two numbers per call: `usage.input_tokens` and `usage.output_tokens`. Long sessions look suspiciously cheap.

The helper uses threshold compaction, the Messages API beta (`compact-2026-01-12`) that summarizes older context at a token threshold. Those two top-level fields total only the non-compaction iterations. Take a request whose `compaction` iteration used 180,000 input and 3,500 output tokens, and whose `message` iteration used 23,000 and 1,000. The top level reports just 23,000 and 1,000.

The tokens consumed and billed for the request are the sum of all entries in `usage.iterations`. In Python, with the response's `usage` object parsed from JSON as a dictionary:

```python
total_in = sum(i["input_tokens"] for i in usage["iterations"])    # 203000
total_out = sum(i["output_tokens"] for i in usage["iterations"])  # 4500
```

Cost tracking and usage audits should both aggregate this way while compaction is enabled.